LawY is a plugin listed in the Claude marketplace for working with legal matters and documents from within Claude. Once it is added to Claude, a user can handle their LawY matters directly in Claude. The plugin does this through the LawY MCP server, which exposes a set of tools for matters, folders and documents.